**How do I tell from Go that my Claude batch is done, and can I show progress while waiting?**

Poll for it. With the Claude Message Batches API in the Anthropic Go SDK, call `Get` in a loop, pause between calls, and stop when the status equals `anthropic.MessageBatchProcessingStatusEnded`. Starting from the `batch` and `err` that `client.Messages.Batches.New` returned:

```go
for {
    batch, err = client.Messages.Batches.Get(ctx, batch.ID, anthropic.MessageBatchGetParams{})
    if err != nil {
        log.Fatal(err)
    }
    if batch.ProcessingStatus == anthropic.MessageBatchProcessingStatusEnded {
        break
    }
    fmt.Println("processing:", batch.RequestCounts.Processing)
    time.Sleep(60 * time.Second)
}
```

For progress, `batch.RequestCounts.Processing` is the number of requests still being processed. The 60-second sleep is an example interval.